Picture a scheduled job that issues a new observability API key, writes it into a Claude API telemetry destination (the OTLP endpoint and headers used for span export), and later has the old key revoked. If the job signs in to the Claude API with an API key and the API refuses it, the new value never lands. The destination goes on using its previous credentials, and span deliveries fail after revocation. The job avoids this by sending a service account's `org:admin` token, where that account has the admin role.